**Practice exercise: reading an `AgentToolContext` setup**

This exercise uses the Python SDK for self-hosted sandboxes in Claude Managed Agents, a beta feature (header `managed-agents-2026-04-01`) on the Claude API and Claude Platform on AWS. The code prepares a tool list for the session tool runner, the helper that runs tool calls for a single session. Here `client` is the SDK client, `work` is a claimed work item, and `AgentToolContext` is the execution context for tool calls.

```python
async with AgentToolContext(
    workdir="/workspace", client=client, session_id=work.data.id
) as env:
    tools = beta_agent_toolset_20260401(env)
```

**Problems**

1. Which module must the two names be imported from?
2. Where are the session's skills downloaded?
3. Which tools end up in `tools`?
4. The agent should write final deliverables to `/data/out` with the `write` tool. Which option makes that directory reachable?
5. Does leaving `/data/out` off that list keep `bash` away from it?
6. What is the toolset call in TypeScript and in Go?

**Answers**

1. Import `AgentToolContext` and `beta_agent_toolset_20260401` from `anthropic.lib.tools.agent_toolset`.
2. They go to `/workspace/skills/<name>/`, following the `workdir` value.
3. The list holds the standard implementations of `bash`, `read`, `write`, `edit`, `glob` and `grep`.
4. The option is `allowed_roots` on `AgentToolContext` (TypeScript: `allowedRoots`; Go: `AllowedRoots`). It extends the reach of the file tools, which are `read`, `write`, `edit`, `glob` and `grep`, to directories beyond the working directory.
5. No. The path confinement guards only the file tools. It is not a sandbox and places no constraint on `bash`.
6. TypeScript uses `betaAgentToolset20260401(ctx)`, and Go uses `agenttoolset.BetaAgentToolset20260401(env)`. Each takes an `AgentToolContext`.